**Typing `chromium` in the Managed Agents cloud sandbox finds nothing. Is there no browser?**

There is one, but it isn't on `PATH`. In Claude Managed Agents (beta) cloud sandboxes, the Anthropic-managed containers for `cloud` environments, Chromium is located at:

```
/opt/pw-browsers/chromium
```

It is the browser used by Playwright, the browser automation library, which is pre-installed for both Python and Node.js. The Python package is installed for the `python3` interpreter, so run Python automation scripts with that command.

You don't need to tell Playwright where the browser is. The sandbox sets the `PLAYWRIGHT_BROWSERS_PATH` variable to `/opt/pw-browsers`, which lets the pre-installed Playwright packages locate Chromium with no configuration.